**Starting a new HTTP or stdio MCP server from Claude Code**

A scaffold for a Model Context Protocol (MCP) server can come out in one of two forms, local stdio or remote HTTP, and Claude produces it after questioning you about what the server is for. Installing the `mcp-server-dev` plugin comes first. With that done, the process is started by typing the plugin's build skill at the Claude Code prompt:

```
/mcp-server-dev:build-mcp-server
```